A moving-company planner lets Claude reason through the first hard question, how to fit a household into a truck, and then switches reasoning off for small talk about dates. The developer expects the input size to drop at that point. It stays high.

Turning thinking off on the Claude API doesn't necessarily remove what came before. Thinking blocks from earlier turns can still stay in the context and be billed as input. A kept block counts at the length of the full thinking, even if its `thinking` text is empty.

The switch has a second cost: changing `thinking.type` misses the prompt cache for messages and, depending on the model, can miss for tools and system prompt. To change which blocks a model keeps, the developer uses thinking block clearing, and token counting measures the conversation before it is sent.